A passing joint confirm closes an eval-driven cost-reduction search for a Claude-powered app. The joint confirm is the run at the end of that search, and its gates are the criteria that the chosen configuration has to meet. When the run clears those gates, the team ships the configuration and does no further searching. This is the success branch of the search's overall stopping rule. The procedure assumes that the app has an eval for measuring quality, since the goal is lower cost at equal-or-better quality.